**Separate cache markers for tool definitions?**

*My Go agent sends Claude a big set of tool definitions plus a long system prompt. I believed each needed its own cache marker, so I'm about to add two. Is that required?*

One is enough to cover both. In the Claude Go SDK, `System` is a slice of `anthropic.TextBlockParam`. Setting `CacheControl`, the prompt caching marker, on the last block of that slice caches the tools and the system prompt together:

```go
System: []anthropic.TextBlockParam{{
    Text:         longSystemPrompt,
    CacheControl: anthropic.NewCacheControlEphemeralParam(),
}},
```

With a single block, as shown, that block is also the last one. If you split the prompt into several blocks, the marker goes on the final element. This value uses the default 5-minute TTL.